"End customers" is the term that Claude API user profiles use for an organization's own customers who use Claude through its product or platform. Two examples are the users of an app who talk to its support chatbot, and developers who buy resold API access, such as through a gateway. Someone counts as an end customer even without ever seeing the name Claude. A user profile, which lets Anthropic tell one end customer's traffic apart from the rest, is created for each of them.